The business-pulse skill, which produces a business briefing called a pulse in Anthropic's small-business plugin, gives Claude two instructions for when QuickBooks returns an empty response or an error. The Cash section header stays, and a note goes in the appendix:

```
→ Cash section header present with: "n/a — QuickBooks unavailable (sync error or auth required)"
→ "Sources unavailable: QuickBooks — returned empty response" in appendix
```

With both in place, the owner sees the gap explicitly and can decide whether to reconnect QuickBooks or proceed with a partial pulse.